`GoogleCloudBackend.fromEnv()` is the Java SDK method that reads environment-based configuration for Claude Models on Google Cloud (Anthropic managed). It picks up Application Default Credentials along with the variables for the project (`ANTHROPIC_GOOGLE_CLOUD_PROJECT`, then `GOOGLE_CLOUD_PROJECT`), workspace (`ANTHROPIC_GOOGLE_CLOUD_WORKSPACE_ID`), location (`ANTHROPIC_GOOGLE_CLOUD_LOCATION`), and base URL (`ANTHROPIC_GOOGLE_CLOUD_BASE_URL`).

```java
GoogleCloudBackend.fromEnv()
```